**Producing a marked-up copy of a PDF**

Lucía edits a newsletter and marks supporting passages in shareholder letters by hand after Claude answers her questions. A colleague who codes offers to automate the highlighting.

The Claude Cookbook citations notebook, which uses `claude-sonnet-5-5`, does this. Because PDF citations in the Claude API locate text only by page number, it pairs Claude with PyMuPDF, installed as `pymupdf` and imported in Python as `fitz`, to create a new annotated PDF. Here `pdf_citations` is the list of `page_location` citations from the response, and the two paths name the original and new files:

```python
import fitz  # PyMuPDF

doc = fitz.open(pdf_path)
for citation in pdf_citations:
    text_to_find = citation.cited_text.replace("\u0002", "")
    start_page = citation.start_page_number - 1
    end_page = citation.end_page_number - 2
    for page_num in range(start_page, end_page + 1):
        page = doc[page_num]
        for inst in page.search_for(text_to_find.strip()):
            highlight = page.add_highlight_annot(inst)
            highlight.set_colors({"stroke": (1, 1, 0)})
            highlight.update()
doc.save(output_pdf_path)
doc.close()
```

Matches found on the cited pages appear in yellow.